To control how deeply Claude Sonnet 5.6 thinks, a developer adjusts the effort parameter; a Claude API request that leaves it unset gets `medium`. Earlier Claude models had a manual mode based on `budget_tokens`, called extended thinking. Claude Sonnet 5.6 instead chooses its own amount of thinking under the guidance of effort. That behavior is named adaptive thinking, and on this model it is always on.